Priya runs engineering at a small agency, and five client requests have landed in one month. An airline wants incoming complaints sorted, a gym chain wants a help chatbot, a hobby forum wants posts screened, a law office wants contracts condensed, and a furniture store wants a shopping assistant. She would rather not design each system from a blank page.

Anthropic publishes in-depth production guides for Claude Platform that match all five jobs. They cover ticket routing, customer support agents, content moderation, legal summarization, and commerce agents. Priya can assign the ticket routing guide to the airline project and the customer support agent guide to the gym. Content moderation fits the forum, legal summarization fits the law office, and the commerce agent guide fits the furniture store. Each guide explains how to build that common use case with Claude.